Settings > Desktop app, inside the Claude Desktop app, is where users go to save data from Dispatch, the Claude Cowork feature that Anthropic's changelog listed as retired on December 11, 2026. It has to be opened on the computer that was used with Dispatch. The saving options are offered for a limited time: they remain for at least 30 days after the user's retirement notice appeared.